**Computer use: prompt wording that makes Claude confirm outcomes**

Computer use on the Claude API benefits from an explicit verification instruction, because Claude models such as Claude Opus 5.5 sometimes act as if an action succeeded without checking its result. The instruction asks for a screenshot after every step, a one-sentence verdict, and a retry on failure:

```text
After each step, take a screenshot and carefully evaluate if you have achieved the right outcome. State in one sentence what the screenshot shows and whether the step succeeded. If it didn't, try again. Only when you confirm a step was executed correctly should you move on to the next one.
```